Porting code for the beta Claude Platform on AWS client between languages means renaming its credential settings. An API key is `apiKey` in TypeScript and PHP, `APIKey` in Go, `.apiKey()` in Java, `AwsClientOptions.ApiKey` in C# and `Auth::ApiKey` in Rust. A named profile is `awsProfile`, `AWSProfile`, `.awsProfile()`, `AwsClientOptions.AwsProfile` and `Auth::Profile` respectively. An access and secret key pair uses `awsAccessKey`/`awsSecretAccessKey`, `AWSAccessKey`/`AWSSecretAccessKey`, `.awsAccessKey()`/`.awsSecretAccessKey()`, `AwsClientOptions.AwsAccessKey`/`AwsClientOptions.AwsSecretAccessKey`, or Rust's `Auth::provider()` with `aws_credential_types::Credentials`. Python's `aws_secret_key` becomes `aws_secret_access_key` in Ruby.